**Q: Set `mention_only`, and Claude still replied untagged. Broken?**

Likely not, because the mode has two exceptions. In the Claude Tag API (beta, Claude Enterprise organizations only), the reply mode `{"type": "mention_only"}`, shown in claude.ai as **Only when @-mentioned**, has Claude reply when a person @-mentions it. The first exception is a thread that Claude is already part of, where it can reply without a mention. The second is a code channel, meaning a Slack channel started from another channel, where Claude also replies to a person's messages without a mention. Check whether the reply you saw fits either case.